If an image was part of a session on a user's machine, the exported record shows a placeholder `text` block in its position instead of the image. That stand-in appears in local session transcripts from the Compliance API wherever binary content was dropped. Transcripts in general exclude images, other binary data, and thinking blocks, keeping just the user's prompts, the assistant's responses, and tool activity.